**What a Claude response object records besides the reply (Python SDK)**

A call to `client.messages.create()` in the Anthropic Python SDK returns more than the text that Claude wrote. The same object carries a record of consumption and an identifier for the request.

The consumption record is the `usage` property. It gives the exact token usage of that request and prints in a form such as `Usage(input_tokens=25, output_tokens=13)`. Since it belongs to a response, it exists only after the request has been made. A number needed earlier comes from a separate method, `client.messages.count_tokens(...)`, which counts tokens before you send.

The identifier is `_request_id`. Most SDK methods return an object with this property, and the SDK copies its value from the `request-id` response header. Anthropic asks for this ID in any report about a request.

```python
from anthropic import Anthropic

client = Anthropic()
message = client.messages.create(
    max_tokens=1024,
    messages=[{"role": "user", "content": "Name three rivers in Asia."}],
    model="claude-opus-5-6",
)
print(message.usage)
print(message._request_id)  # for example, req_018EeWyXxfu5pfWkrYcMdjWG
```

The leading underscore can mislead. In this SDK a property, method or module whose name starts with `_` is private unless documented otherwise, and `_request_id` is one that is documented as public.

Where you read the ID matters. It lives on the top-level returned object. A nested object raises `AttributeError` when asked for `_request_id`, and so does a message assembled from a stream. The streaming helper has its own attribute, spelled without the underscore:

```python
with client.messages.stream(
    max_tokens=1024,
    messages=[{"role": "user", "content": "Name three rivers in Asia."}],
    model="claude-opus-5-6",
) as stream:
    print(stream.request_id)
```